# Decision guide: which terms apply to my use of Claude, and how is Anthropic's DPA accepted?

Anthropic's Data Processing Addendum (DPA) is accepted together with its Commercial Terms of Service. Two questions settle whether that rule describes your situation.

**Question 1: Do you reach Claude through a third-party platform or service provider?**

If you do, the terms of service of that third-party platform govern your use of Claude in those cases. Read that provider's terms for that usage. If you get Claude directly from Anthropic, continue to the second question.

**Question 2: Is the product commercial or consumer?**

Claude for Work and the Claude API are examples on the commercial side. Claude Free and Claude Pro are examples on the consumer side. Anthropic's explanation of how the DPA is incorporated and accepted is written for commercial products, while consumer products have their own separate guidance.

| How you use Claude | Category | What applies |
|---|---|---|
| Claude for Work | Commercial product | Accepting the Commercial Terms of Service also accepts the DPA |
| Claude API, directly from Anthropic | Commercial product | Accepting the Commercial Terms of Service also accepts the DPA |
| Claude Free or Claude Pro | Consumer product | Separate consumer guidance |
| Claude through a third-party platform or service provider | Third-party access | The platform's terms of service |

An organization that uses the Claude API directly for one project and a third-party platform for another lands in two rows, because the third-party rule applies to the cases where Claude is accessed that way.